The `id` and `type` fields appear in the example response of the Claude API's Get RBAC Group endpoint, a beta organization endpoint for Claude Enterprise organizations only. In that example the `id` of the RBAC (role-based access control) Group begins with the prefix `rbac_group_`, and `type` is the string `"rbac_group"`. These are the two lines of the response:

```json
"id": "rbac_group_012rppKaSVsmTo6NqRDXQXNF",
"type": "rbac_group"
```